Claude Fable 5.1, Claude Opus 5.5, Claude Sonnet 5.5, and Claude Haiku 5.5 were the models that Google Cloud customers could use through Anthropic's managed service as of October 22, 2026. For later releases, Anthropic stated that new models arrive on the service as they launch. The service, declared generally available that day, is Claude Models on Google Cloud (Anthropic managed).